The Autonomous Coding Agent Demo in Anthropic's claude-quickstarts repository runs every session with a fresh context window. Progress is persisted through two mechanisms: the `feature_list.json` file of test cases and git commits. Between sessions the agent continues automatically after a delay of 3 seconds. Pressing `Ctrl+C` pauses the run, and running the same command again resumes it.